For an AI agent working on mobile app releases, four tool names relate to creating and deleting releases, creating approvals and rejecting a submission as a developer: `create_release` and `delete_release` for releases, `create_approval` for approvals, and `developer_reject_submission` for submissions. All four are among the tools in the Runway (runway.team) connector for Claude, listed on the claude.com marketplace.